**Q: I saw that Claude Opus 5.5 scored lower with a 128k output cap than with 64k. So a bigger cap makes it worse?**

The numbers are real, but the cap doesn't account for them. In Anthropic's internal repository-task benchmark, Claude Opus 5.5 at `medium`, its default effort, solved 75.6% of tasks with a 64,000-token output cap and 68.9% with 128,000. Each figure comes from one run, and neither cap cut off a single attempt, so the limit never came into play. The low cap is where truncation did occur: at 16,384 tokens, Claude Opus 5.5 solved 57.6%, the average of two runs (58.2% and 57.0%). In these Claude API agent runs, any turn reaching the cap ended its attempt.